# Version note: voice dictation errors that changed across Claude Code releases

The same fault in Claude Code voice dictation can be reported differently depending on the installed version, so the version matters when reading an error.

**Silent microphones (v2.1.200).** `Voice connection failed` means that a recording never reached the transcription service because the connection failed, and the remedy is to check the network and try again. A recording with no audio in it reports `No audio detected from microphone` instead. Before v2.1.200, a silent microphone could report a connection failure, which suggested a network problem when the input device was at fault.

**The failure pause (v2.1.202).** After three dictation failures inside 10 seconds, Claude Code displays `Voice input is failing repeatedly and has been paused` and holds dictation until 10 seconds have gone by since the first failure. Before v2.1.202, only start-up failures were counted toward that pause. The message usually indicates that the microphone or audio stack can't capture audio, for instance on a headless server, in a remote shell lacking audio passthrough, or with microphone permission denied. Confirm a working input device and repair the cause before triggering voice again.

**Refused connections (v2.1.229 through v2.1.231).** When a server refuses the dictation connection, Claude Code shows `Voice stream error: WebSocket upgrade rejected with HTTP <status>`. Native builds of v2.1.229 through v2.1.231 didn't show that message. They went on recording, the footer in hold mode (recording while the key is held) still read `listening…`, and `Voice connection failed` was reported once the user stopped recording.

On native builds of those three versions, and on versions before v2.1.200, `Voice connection failed` could therefore stand for something other than a network failure.